**Q: I'm noting down the endpoints for the plugins we use. The Blockworks plugin for Claude connects to mcp.blockworks.com, right?**

Yes, that is the correct address. According to the plugin's listing in the Claude marketplace, the component named simply Blockworks connects to `mcp.blockworks.com`. That connector is one of four things included in the Blockworks plugin, which supplies crypto research and market data from Blockworks. The other three are the crypto-research skill, the `/research` command and the crypto-analyst agent, and each of them is described as working with Blockworks data, documents or datasets.